**`tag_session()`**

`tag_session(session_id, tag, directory=...)` attaches one string, called a tag, to a stored session in the Claude Agent SDK for Python, v0.1.51 or later. The string can express any categorization the product needs, with `"archived"`, `"needs-review"` and `"favorite"` as typical values. To remove a tag, pass `None` in its place.

```python
from claude_agent_sdk import tag_session

project_dir = "/path/to/project"
tag_session(session_id, "favorite", directory=project_dir)
tag_session(session_id, None, directory=project_dir)  # clears the tag
```